Always fixing the behavior that most often costs the grade leaves a gap in `/claude-api hillclimb`, the loop that improves a Claude-powered app against a fixed eval. The per-round analyzer goes to the worst bucket first, so buckets holding only one or two failed cases are never reached, however many of them exist. A single round that adds minimal coverage across all uncovered dimensions, called a breadth pass, addresses them. The neglected collection of small buckets is the long tail.